Claude Code GitHub Actions runs that use a cloud provider (Amazon Bedrock, Google Cloud's Agent Platform, or Microsoft Foundry) usually fail in one of two places. The first is authentication errors, which are usually an OpenID Connect (OIDC) misconfiguration. The second is trigger and CI problems, which behave just as they do when the Claude Code GitHub Action calls the Claude API.